**Fine-grained tool streaming behind a custom base URL**

*Q: Fine-grained tool streaming never shows up in our gateway traffic from Claude Code. Bug?*

It isn't a bug. Claude Code enables fine-grained tool streaming by default only on direct connections to Anthropic. As soon as requests go through a custom base URL, for example a gateway named in `ANTHROPIC_BASE_URL`, the feature starts out disabled. Developers have to opt in on their side by setting an environment variable:

```bash
export CLAUDE_CODE_ENABLE_FINE_GRAINED_TOOL_STREAMING=1
```

With that variable set, the gateway receives fine-grained tool streaming from Claude Code. The feature belongs to a small set of diagnostics and defaults reserved for direct connections, and that set can differ from one release to the next.